**`https://zoom.us/oauth/token` and the authorization code exchange**

`https://zoom.us/oauth/token` is where the backend in the Zoom plugin's In-Client OAuth example (Anthropic's `knowledge-work-plugins` repository) POSTs to trade an authorization code for tokens. The request has four params: `grant_type`, `code`, `redirect_uri` and the PKCE `code_verifier`. Its Basic Authorization header is the base64 encoding of the client ID and client secret joined by a colon.

```javascript
const tokenResponse = await axios.post('https://zoom.us/oauth/token', null, {
  params: {
    grant_type: 'authorization_code',
    code,
    redirect_uri: process.env.ZOOM_APP_REDIRECT_URI,
    code_verifier: req.session.codeVerifier
  },
  headers: {
    'Authorization': 'Basic ' + Buffer.from(
      `${process.env.ZOOM_APP_CLIENT_ID}:${process.env.ZOOM_APP_CLIENT_SECRET}`
    ).toString('base64')
  }
});
```